**Q: My server crashed during a long MCP Inspector load test and the run ended way before the duration I set. What triggered that, and would a tool that returns errors do the same?**

The Inspector stops a load run early once 50 calls in a row have thrown, or once calls have done nothing but throw for a full second. This keeps a dead server from filling the rest of the window with thousands of instant failures.

A tool that returns errors won't trigger the stop. Only thrown calls count, since a tool error is the server answering.

The summary covers the calls that completed, a warning goes to stderr, and the exit code is unchanged. The summary also carries this field:

```json
"stoppedEarly": { "reason": "consecutive_errors" }
```